**A warning that points to a file that isn't there**

Nadia runs Claude Code from a release script that passes JSON inline to `--settings`. A `-p` run with text output warns that a rule "is not matched by file permission checks" and cites a `claude-settings-<hash>.json` path that she can't find on disk.

The full warning names the rule, the replacement to write, and the rule's origin in parentheses:

```text
Permission deny rule (.claude/settings.json): Write(docs/**) is not matched by file permission checks — only Edit(path) rules are. Use Edit(docs/**) instead (Edit rules cover all file-editing tools).
```

The parentheses hold a settings file path, as above, or the flag itself for `--allowed-tools` and `--disallowed-tools`. A `claude-settings-<hash>.json` path that doesn't exist stands for an inline `--settings` value, so Nadia fixes the rule in the JSON that her script passes to that flag. Had the parentheses read `managed policy settings`, she would forward the warning to the maintainer of those settings.